**What the `/test` endpoint leaves unchanged**

The beta Claude API endpoint below, Test a Telemetry Destination, sends a test span to an OpenTelemetry destination registered for the organization:

```
POST /v1/organizations/telemetry_destinations/{destination_id}/test
```

Running it does not change the destination's configuration, its `state` or its `delivery_health`. The endpoint is not limited to enabled destinations either, since a disabled destination can be tested too.